**`/mcp` for checking a plugin's MCP server**

`/mcp` is the Claude Code session command that shows the status of an MCP server, including one supplied by a plugin you're developing. A plugin defines its MCP servers in `.mcp.json` at the plugin root, meaning the plugin's own directory. Type the command in the session:

```
/mcp
```

A healthy server appears as connected. If it isn't listed that way, move on to troubleshooting an MCP server that doesn't start.